Owen's Windows fleet meets the hardware requirements for Claude Desktop on third-party (3P), and the `.msix` package installed cleanly. Even so, on the centrally managed PCs Claude's shell commands fail, and he can't see what the hardware has to do with it. His security team controls Windows user rights from a central policy.

One of those rights is worth checking. Claude Desktop runs a virtual machine on the device for tasks, in which Claude works with files and tools. If an organization assigns the Windows **Log on as a service** user right through Group Policy or MDM (mobile device management), that policy can stop the virtual machine from starting. On Windows devices where a security policy blocks it, tasks still start, but the shell commands Claude runs in them fail. Owen asks the security team whether either system assigns that right.